An app that lists Zoom Room locations, reads one location's profile, then edits that profile or moves the location under a different parent touches four Zoom API endpoints but only three granular OAuth scopes. The two changes share a single update scope. The Zoom plugin's `granular-scopes.md` reference gives these names, each also offered with `:master` in place of `:admin`:

```
List Zoom Room locations             zoom_rooms:read:list_locations:admin
Get Zoom Room location profile       zoom_rooms:read:location:admin
Update Zoom Room location profile    zoom_rooms:update:location:admin
Change the assigned parent location  zoom_rooms:update:location:admin
```